**Adding Claude support from the terminal**

Devraj is a computer science student building a flashcard generator in C# for his biology classmates. He works in a plain editor and a terminal, and he wants to know the single command that brings Claude support into his project.

The library he needs is the Anthropic SDK for C#, which gives C# applications access to the Claude API. He installs it with the .NET command-line tool:

```bash
dotnet add package Anthropic
```

The package name is `Anthropic`, with nothing added before or after it. Version 10 and later of that NuGet package is the official SDK, whereas versions 3.X and below belonged to the tryAGI community-built SDK. His project must support .NET Standard 2.0 or later. After installing, he adds `using Anthropic;` and `using Anthropic.Models.Messages;` to his code and creates an `AnthropicClient`.